**Don't assume every key went dark when a contractor left**

After a contractor is taken out of a Claude Platform organization, a service account key that they created still authenticates, and so do ordinary workspace API keys. Only two kinds of key end with the membership: the contractor's personal keys and the keys they made in the Claude Code workspace. Removing a user therefore cuts off part of the keys tied to them, and an audit of the remaining keys with the Admin API shows what is left.